Whenever a refactoring conversation gets long, Priyanka, a mobile developer, quits Claude Code and starts over. Her model can hold a million tokens, but she wants her sessions kept much smaller, and restarting by hand is her way of doing it.

An environment variable does this for her:

```bash
export CLAUDE_CODE_DISABLE_1M_CONTEXT=1
```

With it set, auto-compaction, the feature by which Claude Code compacts a conversation when it reaches a size threshold, normally holds sessions on 1M-context models to a 200K window. Claude Code enforces that limit on its own for every model it recognizes as having a native 1M window. For a model ID it doesn't recognize, it compacts at the window it assumes for that model.

Other configuration can defeat the cap. In that case Claude Code warns that the 200K limit isn't enforced, and `CLAUDE_CODE_AUTO_COMPACT_WINDOW=200000` restores it.